**Which Rally MCP tools handle study setup?**

The Rally MCP plugin, which is Rally's MCP server in the Claude marketplace, lists five tools that concern building and managing studies: `build_study`, `build_screener`, `build_survey`, `close_study` and `get_consent_forms`. Going by their names, the three `build_` tools cover a study, a screener and a survey, `close_study` closes a study, and `get_consent_forms` retrieves consent forms. These tools line up with the listing's description that users can manage studies and draft new studies through conversation with their assistant.